A site reliability engineer reviewing a migration from the OpenAI Agents SDK worries about losing its built-in tracing dashboard. He also wonders whether monitoring must be finished before launch. The Claude Agent SDK answers the first concern with native OpenTelemetry (OTel), the standard it uses for emitting metrics and events. The SDK shares the Claude Code runtime, which exports OTel metrics and events when enabled, so data flows to the observability stack the team already operates.

As for timing, telemetry is optional and is not required for the port. The agent runs identically whether it is on or off, so he can ship first and connect monitoring later. Enabling it is a matter of environment variables, starting with `CLAUDE_CODE_ENABLE_TELEMETRY=1` and followed by the OTLP exporter, protocol and endpoint settings.